Omar manages a product that sends a bot into Zoom workshops. Customers want different things from it: an audio file, live text, a playable video, or analysis of what is on camera. He asks engineering what the captured data can become.

The Zoom plugin's Meeting SDK Bot (Linux) guide, in anthropics/knowledge-work-plugins, leaves saving the recording to the developer, since the SDK's `StartRawRecording()` only opens raw streams. It lists three typical outputs:

- PCM audio, the raw audio the bot receives, goes to a WAV/FLAC encoder or to a streaming transcription pipeline.
- YUV420 video, the raw frames, goes to an FFmpeg transcode to MP4 or to a frame-by-frame computer-vision (CV) pipeline.
- A mixed bot pipeline captures raw data first and post-processes it after leaving the meeting.

Omar's first two requests fit the audio routes, and the last two fit the video routes.